**Organization-wide rate limits: listing only in the Anthropic TypeScript SDK**

Rate limits appear at two levels in the beta organization resources of the Anthropic TypeScript SDK. For a single workspace they can be both listed and updated through `client.beta.organization.workspaces.rateLimits`. For the whole organization there is just one operation, a GET on `/v1/organizations/rate_limits` that needs no ID argument and produces a `BetaOrganizationRateLimitsPageCursor`. That read is `client.beta.organization.rateLimits.list`, and no `update` exists beside it.

```ts
// organization level: list only
client.beta.organization.rateLimits.list({ ...params })
// workspace level: list and update
client.beta.organization.workspaces.rateLimits.list(workspaceID, { ...params })
client.beta.organization.workspaces.rateLimits.update(rateLimitID, { ...params })
```